**What arguments does `Anthropic::FoundryClient.new` expect?**

*I have a Microsoft Foundry resource name and a key. I can't find an extra Foundry gem for Ruby, and I'm unsure what the keyword arguments are called.*

You don't need a separate Foundry gem, since `Anthropic::FoundryClient` is part of the main `anthropic` gem of the Anthropic Ruby SDK. Pass `resource:` together with a credential. With a key, the credential is `api_key:`:

```ruby
client = Anthropic::FoundryClient.new(
  resource: "your-resource",
  api_key: "your-api-key"
)
```

Teams that authenticate through Microsoft Entra ID pass `azure_ad_token_provider:` in place of `api_key:`. As an alternative to constructor arguments, set the `ANTHROPIC_FOUNDRY_RESOURCE` and `ANTHROPIC_FOUNDRY_API_KEY` environment variables, which carry the resource and the API key.